**In Python I only check `stop_reason == "max_tokens"` before continuing. Is that enough?**

It misses two pause types and doesn't confirm that a token exists. With Resumable Messages (beta), read `resumption` when `stop_details.type` is `"max_tokens"`, `"server_timeout"` or `"pause_turn"`, then require the type `"available"`. Append the blocks only if `content` is non-empty. Here `paused` is the final message of a first request sent with `resumption={"type": "enabled"}`, and `client` and `messages` are the ones that it used:

```python
resumption = None
if details := paused.stop_details:
    match details.type:
        case "max_tokens" | "server_timeout" | "pause_turn":
            resumption = details.resumption

if resumption and resumption.type == "available":
    if paused.content:
        messages.append({"role": "assistant", "content": paused.content})

    with client.beta.messages.stream(
        model="claude-opus-5-6",
        max_tokens=32768,
        messages=messages,
        resumption={"type": "enabled", "token": resumption.token},
        betas=["resumption-2026-10-08"],
    ) as stream:
        resumed = stream.get_final_message()
```

This resumes once. The resumed response can pause too.